How long should the opening of a tutorial notebook be, and what goes in it? A technical writer asks this after her draft opening has grown to six paragraphs. The cookbook-audit style guide in the anthropics/claude-cookbooks repository gives a structure with lengths for the introduction of a cookbook notebook. First comes a hook with the problem, in 1-2 sentences. Then comes why it matters, also in 1-2 sentences. After that, 2-4 bullet points state what the reader will be able to do, written as learning objectives. The last element is optional: one sentence on what the work unlocks, meaning its broader applications. The structure serves the guide's stated purpose for an introduction, which is to frame the notebook around the problem solved and the value delivered. The writer cuts her six paragraphs down to these elements.